`clear_tool_uses_20250919` is the context edit type that switches on server-side tool-result clearing in the Claude API. Tool-result clearing replaces old `tool_result` blocks with short placeholders so that an agent's context window stays bounded. The edit is listed in the `edits` array of the `context_management` request parameter, and the request must also send the beta `context-management-2025-06-27`. In Python, the two request arguments look like this:

```python
betas=["context-management-2025-06-27"],
context_management={
    "edits": [
        {
            "type": "clear_tool_uses_20250919",
            "trigger": {"type": "input_tokens", "value": 30_000},
            "keep": {"type": "tool_uses", "value": 4},
            "clear_at_least": {"type": "input_tokens", "value": 10_000},
        }
    ]
},
```